Technical discussion, triage, and proposal review for the official Model Context Protocol (MCP) server registry take place in a 30-minute working session held every week. On Discord, the matching channel is `#registry-dev`. The session and the channel both belong to the group that Stacklok's Radoslav Dimitrov leads, which is the MCP Registry Working Group.